To add to the claims ledger in a `/math-proof:siege` run (math-proof plugin), the judge writes a status word, a one-sentence claim and a locator, as in "PROVED: one-sentence claim — locator"; REFUTED and OPEN lines follow the same pattern. A locator is a result file stem such as `round2_q3`. Withdrawals look like "RETRACT 4: one-sentence reason entry 4 no longer stands". Only the current round's new lines are written, one per line, and they go in `DIR/round{r}_ledger_block.md`.